The short text report is one of the closing outputs of a `/claude-api hillclimb` run, which iteratively improves a Claude-powered app on an eval. It goes in the PR description if the user wants a PR, and in a markdown file otherwise. It is a companion to `report.html`, not a replacement: for transcripts and per-case detail it points to `report.html` rather than repeating that material inline.